After September 22, 2026, a Claude Enterprise job that filters the Compliance API chat list by both user and update time fails with a 400 error. The replacement drops the user filter, walks List chats organization-wide with `order_by=updated_at`, and selects from the results the chats belonging to the custodians, meaning the named users being followed. Filtering by user is still appropriate for `created_at`-ordered exports. The deprecated pairing to look for in existing code is `user_ids[]` sent together with any `updated_at.*` bound.